**Review comments: moving a Managed Agents environment to self-hosted**

A pull request switches a team's Claude Managed Agents setup (beta header `managed-agents-2026-04-01`) to a self-hosted environment. The old environment, meaning the resource that sessions run in, had `limited` networking with a short `allowed_hosts` list. The author changed the type to `self_hosted` and carried the `networking` and `packages` settings across into the new `config`. The agent, which uses `web_search` and `web_fetch`, was left untouched.

**Comment 1: drop the carried-over settings.** For `type: "self_hosted"`, neither `networking` nor `packages` applies. The `config` should be reduced to this:

```json
{"type": "self_hosted"}
```

**Comment 2: the web tools lose their limit in this move.** Under `limited` networking, `allowed_hosts` covered `web_search` and `web_fetch` too, so the old list was restricting those tools. Self-hosted environments do not limit them. The same loss would have occurred on a switch to `unrestricted` networking. As written, the change leaves both tools without the host restriction that the team had before.

**Comment 3: restore the restriction on the agent.** The agent toolset offers per-tool controls that are valid in both environment types. Put the permitted sites in `allowed_domains`, or name the sites to exclude in `blocked_domains`. If the agent needs only one of the two tools, set `enabled: false` on the other.

**Requested changes:** strip `config` to the bare type, and decide separately for `web_search` and for `web_fetch` whether to disable it or give it a domain list in the agent toolset.